The message `so organization-managed PreModelSwitch hooks could not be checked` can accompany a refused model switch in Claude Code versions before v2.1.323. PreModelSwitch hooks run before a requested switch applies and can block it or ask for confirmation. If you see this message, update Claude Code, which you can do by running `claude update`. Current behavior lets you switch models even when a managed plugin or its hooks fail to load.